Four AI agents, each specialized for a different stage of the scientific process, share one source of reasoning: Claude. Their names are Crow, Falcon, Owl and Phoenix, and the last of these carried an experimental label in Anthropic's case study. The group that built this set of four is the research automation nonprofit FutureHouse.